The token says `org:admin`, so the developer at a parking-reservation app expects it to do everything. It comes from a federation rule, and the automated job holding it should give a new team lead the admin role in the Claude Console organization. It cannot.

In the Admin API, managing admins means inviting an admin, giving a member the admin role, or changing or removing an admin. The scope alone doesn't permit that: an access token from a federation rule with `org:admin` can't manage admins.

An access token obtained by signing in with the `ant` CLI can, under two conditions. The person signing in must be an admin, and if IP allowlisting is on, the token has to be used from an address on the list. An existing admin therefore signs in and sends:

```
POST https://api.anthropic.com/v1/organizations/users/{user_id}
```